# Code review: parsing the Delete Environment response

A cleanup script calls the Claude API's beta Delete Environment endpoint (`DELETE /v1/environments/{environment_id}`) and saves the body in the shell variable `response`. The submitted change then logs the result with `jq`:

```bash
deleted=$(echo "$response" | jq -r '.id')
echo "Deleted $deleted"
```

**Comment 1: `id` is deprecated.** The response is a `BetaEnvironmentDeleteResponse` object with the fields `type`, `environment_id` and `id`. The last one is deprecated, and code should read `environment_id` instead. The swap changes nothing in the log, because `id` always has the same value as `environment_id`. An HTTP 200 body shows the duplication:

```json
{
  "id": "env_011CZkZ9X2dpNyB7HsEFoRfW",
  "environment_id": "env_011CZkZ9X2dpNyB7HsEFoRfW",
  "type": "environment_deleted"
}
```

**Comment 2: success is assumed.** The script prints "Deleted" whatever came back. A confirmation has `type` equal to `"environment_deleted"`, so test for that value before reporting a deletion.

**Comment 3: failures are not reported.** This endpoint has two specific error codes, `organization_on_hold` and `claude_code_key_creator_not_member`. Both arrive with HTTP status 400, so the status alone cannot tell them apart. The code is the value of `error.details.error_code` in the response body. The general HTTP errors that any method can return are possible too, so the failure branch should print the full body along with the code.

Suggested revision:

```bash
if [ "$(echo "$response" | jq -r '.type')" = "environment_deleted" ]; then
  echo "Deleted $(echo "$response" | jq -r '.environment_id')"
else
  echo "Failed: $(echo "$response" | jq -r '.error.details.error_code')"
  echo "$response"
fi
```